An internal finance bot written in TypeScript finds `report.pdf` on disk each quarter. The developer wants to hand the PDF to Claude Platform once, get back something to refer to it by, and log how big it was.

The Files API does this through `client.files.upload`. It needs no beta header and requires `@anthropic-ai/sdk` 0.119.0 or later. The `toFile` helper, imported from the same package, wraps the read stream and carries the file's type.

```typescript
import Anthropic, { toFile } from "@anthropic-ai/sdk";
import fs from "fs";

const client = new Anthropic();

const uploaded = await client.files.upload({
  file: await toFile(fs.createReadStream("report.pdf"), undefined, {
    type: "application/pdf",
  }),
});

console.log(`File ID: ${uploaded.id}`);
console.log(`Size: ${uploaded.size_bytes} bytes`);
```

`uploaded.id` is the file ID that later Messages API requests pass as `file_id`. `uploaded.size_bytes` is the size in bytes.